**Q: New to C++ on Windows here. Before I build a Zoom Meeting SDK app I apparently need some package manager. Which one, and how do I set it up?**

The tool is vcpkg, a package manager for C++. The Meeting SDK Windows reference in the partner-built Zoom plugin for Claude (in Anthropic's knowledge-work-plugins repository) lists it as the required tool and installs it with four PowerShell commands:

```powershell
git clone https://github.com/Microsoft/vcpkg.git C:\vcpkg
cd C:\vcpkg
.\bootstrap-vcpkg.bat
.\vcpkg integrate install
```

You clone the repository into `C:\vcpkg`, change into that folder, run the bootstrap script and then run the integrate command. The location matters, because the reference's Visual Studio include and library paths point to folders under `C:\vcpkg\packages`.